Check two things before you plan to store customers' Claude safety data in your bucket or theirs: the model and the platform. Only select models are supported. On Amazon Bedrock (bedrock-runtime) and Claude Models on Google Cloud (Google managed), for instance, the list is Claude Fable 5.2, Claude Fable 5.1 and Claude Fable 5. The primary setup walkthrough also assumes that you run on Claude Platform. The feature with these limits is Enterprise Frontier Safeguards (EFS) for customer traffic, which is still in beta.